Marcus maintains an internal wiki of the integrations his engineering group uses, and each entry records the exact names of the functions an AI assistant can call. A colleague has just proposed adding the group's agile planning system, and Marcus needs the names spelled correctly.

The integration is the Zoho Sprints MCP connector, listed in the Claude marketplace on claude.com, which lets AI assistants manage agile projects, sprints and work items using natural language. Its listing shows four tools:

- `ZohoMCP_executeTool`
- `ZohoMCP_getFeatures`
- `ZohoMCP_getSchema`
- `ZohoMCP_listTools`

All four names begin with the prefix `ZohoMCP_`, and none contains the word Sprints. Marcus copies them into the Zoho Sprints entry with their capitalization intact and notes that the total is four.